Three to eight is the range of steps for a multi-item shopping plan, divided by day, person, room or phase according to how the customer will work, with labels taken from the customer's wording. A stated budget is divided among those steps in round figures that the customer can see, and the steps carrying the goal receive more of it. These framing rules for Claude come from `planning-goals`, a skill of the shopping agent in the anthropics/commerce-agents repository that Anthropic publishes on GitHub.